Two screenshots land in the inbox of a developer who maintains Claude's access to a food bank network's stock tools. Both show claude.ai refusing something, and the numbers in them differ.

Each message points to a separate maximum for MCP tunnels in Claude Enterprise:

- **"Limit of 2 certificates reached"** concerns one tunnel. It already has 2 certificate authority (CA) certificates that aren't revoked, and expired ones are included. The same limit can also appear as a setup failure.
- **"Limit of 10 tunnels reached"** concerns the organization. It has 10 tunnels that aren't archived.

The developer remembers only nine production tunnels, but an early trial explains the gap, since each research preview tunnel in claude.ai is part of the 10. A CA leaves its count once it's revoked, and a tunnel leaves its count once it's archived.